**The `view` query parameter (Retrieve a Memory, Amazon Bedrock)**

`view` is an optional query parameter of the beta Retrieve a Memory endpoint in the Claude API on Amazon Bedrock. Its type is `BetaManagedAgentsMemoryView`. It decides whether a `memory` or `memory_version` in the response carries its `content` field. A memory is a text document in a memory store. With `view=basic`, `content` comes back as `null`. A retrieve request that omits the parameter uses `full`.

```
GET /anthropic/v1/memory_stores/{memory_store_id}/memories/{memory_id}?view=basic
```